**Asking about an earlier turn after a V2 session was closed**

Suppose a program on TypeScript Agent SDK 0.2.x told `claude-opus-4-7` "Remember this number: 42", stored the session ID and closed the session. To ask for the number later, it needs a session object tied to that same conversation. Passing the stored ID and a `model` option to `unstable_v2_resumeSession` returns one:

```typescript
await using resumedSession = unstable_v2_resumeSession(sessionId!, {
  model: "claude-opus-4-7"
});

await resumedSession.send("What number did I ask you to remember?");
for await (const msg of resumedSession.stream()) {
  // read the response messages here
}
```

Agent SDK 0.3.142 removed this function along with the rest of the V2 session API; `query()` with `options.resume` replaces it.